Campaign Brief Writer is one of Asana's AI Teammates, the agents that work inside a team's Asana projects. A marketer creates a request stating the objective and the target audience. Campaign Brief Writer picks it up, pulls relevant context and drafts a structured brief that the team can review. Arnab Bose, Chief Product Officer at Asana, said that what used to take days of back-and-forth becomes a fifteen-minute review cycle.